**Q: We're making a file-browser view of agent memory and want one folder level at a time. I assume `depth` of `0` means "top level only"?**

It means the opposite. When listing memories in a Claude Managed Agents (beta) memory store through `GET /v1/memory_stores/{memory_store_id}/memories`, passing `0` for `depth` lists the whole subtree, exactly as omitting the parameter does. The value you want is `1`, which returns only the immediate children.

Depth is measured below `path_prefix`, the parameter that scopes the list to one directory and must end with `/`. For your browser, send `depth=1` with the current folder as `path_prefix`, then repeat the request with a subfolder's path when the user opens it. Any `depth` other than `0` or `1` returns a `400` error.